To get a draft Confidential Information Memorandum (CIM) from Anthropic's Investment Banking plugin, a user names the company the document should cover and passes that name as the argument to a slash command:

```
/cim [company name]
```

That command is `/cim`. Its definition sits in the anthropics/financial-services repository on GitHub, at `plugins/vertical-plugins/investment-banking/commands/cim.md`, where the description reads "Draft a Confidential Information Memorandum" and the argument hint is `[company name]`.